**Auditing a federated workload: how do I calculate what its Claude API token is allowed to do?** *I have the federation rule open in one tab and the service account in another.*

Those two tabs hold everything you need. In Workload Identity Federation, read `oauth_scope` from the federation rule, then read `organization_role` from the service account that the rule targets. The token's effective permissions are the intersection of the two, meaning only what both allow.

The scope works as a hard ceiling. However broad the role is, the access token minted under that rule never goes beyond its `oauth_scope`. For instance, a `workspace:developer` rule aimed at an `admin` service account yields Claude API access in the rule's workspace and nothing more.